**Worked example: from an A/B test to a new draft with the Brevo plugin for Claude**

Suppose a marketer has connected Brevo to Claude through the Brevo plugin in the Claude marketplace and wants to prepare a follow-up email. The listing says that campaign performance, A/B test results, contacts and audience segments can all be explored in plain language inside the conversation, so the marketer types ordinary requests. The tools below, which are the plugin's named operations, are the ones whose names match each request.

1. *"Show my email campaigns, then open the latest one."* The matching tools are `email_campaign_management_get_email_campaigns` and `email_campaign_management_get_email_campaign`.
2. *"How did its A/B test turn out?"* Test results have their own tool, `campaign_analytics_get_ab_test_campaign_result`.
3. *"Which lists and segments do I have, and who is on this list?"* The plugin offers `lists_get_lists`, `lists_get_list`, `segments_get_segments` and `contact_import_export_get_contacts_from_list`.
4. *"Tell me more about this contact."* For contacts there are `contacts_get_contacts`, `contacts_get_contact_info` and `contacts_get_contact_stats`, and for attributes there is `attributes_get_attributes`.
5. *"Draft a follow-up campaign."* The tool named for this is `email_campaign_management_create_email_campaign`.

Two further requests would fall outside what the connection does. If the marketer asked for the new campaign to go out tomorrow morning, or for an old one to be removed, the listing's stated limits would apply: Claude will never send or schedule email campaigns, and it will never delete anything on the user's behalf.